**Q: Rollup rules in TRES Finance can all be deleted through the API whatever state they're in, right?**

No. Only rollup rules in PENDING status can be deleted through the TRES Finance API. To remove an active rule, you have to contact TRES support, and the tres-rollup-rules skill in the TRES Finance plugin for Claude Code tells Claude to direct you there.

Timing therefore matters. A rollup rule, which consolidates repetitive sub-transactions into one entry per day or month, starts in `PENDING` status when it is created and activates on the next processing cycle. Once it has become active, the API can no longer delete it, and an attempt that fails typically does so for this reason.